Three symptoms show that a review grid's columns need fixing before the full run. Paraphrases in a `verbatim` (exact quote) column call for reinforcing the character-for-character requirement. Answers that fall outside the option list of a `classify` column call for adding options or switching the type to `free`. Mostly `unclear` answers mean the column's prompt is ambiguous and should be rewritten. Claude checks for all three during the sample run of the tabular-review skill in Anthropic's corporate-legal plugin, from the claude-for-legal repository.